**`allowed-tools` in repository skills: review before running Claude Code**

A project skill's `allowed-tools` field, which lets Claude use the listed tools without asking for approval, is applied by Claude Code even in a `-p` run in a folder you have never trusted. A skill can therefore grant itself broad tool access. Read the `allowed-tools` of any skills checked into a repository before you run Claude Code there. An organization can withhold the field from repository skills by setting `allowManagedPermissionRulesOnly` in managed settings, which for project skills requires Claude Code v2.1.282 or later.